Hannah directs operations at a regional property management firm and does not write code. Her staff in five offices each use Claude in their own way, and she wants the work done more uniformly. She has found a document on teaching Claude workflows but suspects it was written only for programmers.

Anthropic's "Complete Guide to Building Skills for Claude" names three audiences. The first is developers who want Claude to follow specific workflows consistently. The second is power users who want Claude to follow specific workflows. The third is teams looking to standardize how Claude works across their organization. Hannah's firm belongs to the third group, and her heaviest Claude users may fit the second. The guide's subject is skills, meaning sets of instructions packaged as simple folders that teach Claude how to handle specific tasks or workflows.